**ZDR and HIPAA side by side for Claude Managed Agents**

Two data handling statuses are published for Claude Managed Agents (beta): one for zero data retention (ZDR) and one for HIPAA. Both read "Not eligible," so they are easy to treat as a single rule. They differ in whether an exception exists.

| | Zero data retention | HIPAA |
| --- | --- | --- |
| Status | Not eligible | Not eligible |
| Exception | Self-hosted Managed Agents under Legacy ZDR | None; every Managed Agents sub-feature is covered |
| Endpoints concerned | `/v1/agents`, `/v1/sessions`, `/v1/environments` | The same three endpoints |

**Reading the ZDR column.** Exactly one exception is stated, and it has two parts that must hold together: the Managed Agents deployment is self-hosted, and it falls under Legacy ZDR. A self-hosted deployment that is not under Legacy ZDR follows the general rule and is not eligible.

**Reading the HIPAA column.** No matching carve-out exists. The ineligibility extends to all Managed Agents sub-features, and that includes self-hosted workers, the processes on your own host that claim queued work for sessions. Moving tool calls onto a worker that you operate, whether it is the `ant` CLI worker or one from the Python, TypeScript or Go SDK, leaves the deployment ineligible for HIPAA.

**Three cases**

1. Managed Agents without self-hosting: not eligible for ZDR, not eligible for HIPAA.
2. Self-hosted Managed Agents outside Legacy ZDR: not eligible for ZDR, not eligible for HIPAA.
3. Self-hosted Managed Agents under Legacy ZDR: the ZDR exception applies, and HIPAA remains not eligible.

Only the ZDR answer changes across the three cases.